One shortlist from an apartment relocation service cited the wrong city's rents. The response held several small programs that Claude had run and many lookups, and the developer was matching them by position in the array.

The service uses dynamic filtering, in which Claude writes and runs code that filters web search results before they reach the context window. On the Messages API, such a response also contains the code execution tool's result blocks. Each nested `server_tool_use` and `web_search_tool_result` pair has a `caller` field identifying the code execution call that made it, so grouping by `caller` replaces the guesswork.

Dynamic filtering needs `web_search_20260209` or later, with Claude 4.6 and later models or Claude Mythos Preview. Microsoft Foundry and Claude Models on Google Cloud (Google managed) offer only basic `web_search_20250305`. On `web_search_20260318` and later, `"response_inclusion": "excluded"` drops pairs consumed by completed code execution calls, so debugging calls for the default, `"full"`.